**Sending Claude Code feedback from a third-party provider or without Anthropic credentials**

If you use Claude Code through a third-party provider, or have no Anthropic credentials set up, running `/feedback` saves a redacted archive of the transcript to disk so you can pass it to your Anthropic account team. Send it before the `cleanupPeriodDays` retention period runs out, because the automatic cleanup removes it after that. The archive is written to `~/.claude/feedback-bundles/`.